Lazy authentication is the one case in which a TypeScript connector server that transfers files with Claude may parse bodies on `/mcp`. Such a server, built on the experimental `io.modelcontextprotocol/files` extension, needs two things together. One is an Express error handler that leaves the request out of the logs, because a call that fails to parse can carry an upload's `requestState`. The other is a size limit above the parser's 100 KiB default, set with `express.json({ limit: "4mb" })`.